**Sign Out User and OAuth tokens**

Sign Out User, the Claude API endpoint at `POST /v1/organizations/users/{user_id}/sign_out`, ends the OAuth tokens that were issued to the member for the calling organization. Apps that depend on those tokens, such as Claude Code, must sign in again. The cutoff is not guaranteed to be instant: a token almost always stops working at once, but it can take up to an hour. The endpoint is in beta for Claude Enterprise organizations.